Posting one vacancy costs a recruiting agency half an hour: open four job boards in separate tabs, complete each submission form, then read the confirmation pages. The developer automating it first reached for Claude's computer use tool, which operates a whole desktop, although no step ever leaves the browser.

When the whole task occurs inside webpages, such as filling forms, reading page content and working across tabs, the browser use tool is a closer fit than computer use. The agency's application drives a browser it controls and returns screenshots or page state. The Claude API declaration is a toolset entry:

```json
{
  "tools": [{ "type": "browser_toolset_20260801" }]
}
```

The `browser_toolset_20260801` entry takes no `name`. The toolset is made up of member tools, and any that the agency doesn't want are turned off individually through the entry's `configs` field.